A museum's events coordinator, Hana, is organizing a fundraising gala. She has to plan the evening, get the invitation approved, collect requests from other departments and keep track of prospective sponsors. She asks whether one tool can hold both the planning and the sponsor contacts.

The monday.com listing in the Claude marketplace describes both uses. It says that teams of people and agents use monday.com as a task tracker and project tracking hub. In that role it serves for planning campaigns and events, tracking milestones, dependencies and workload, managing approval workflows and request intake, and sharing status updates across projects and portfolios.

The listing adds that teams also use monday.com as a CRM for managing leads, contacts and deals. For Hana, the gala plan, approvals and requests fall under project tracking, while sponsors fit the CRM side as leads, contacts and deals.